Suppose a memory store holds both `/notes/todo.md` and `/notes-archive/todo.md`, and only the first is wanted. A prefix of `/notes/` selects it and skips the second, because matching works on whole segments. Such a prefix is required to end in `/`, and leaving it out produces a listing of the entire store. In the Anthropic Terraform provider, this filter is the `path_prefix` argument of the `anthropic_beta_memories` data source.

```hcl
data "anthropic_beta_memories" "todo" {
  path_prefix     = "/notes/"
  memory_store_id = "memstore_..."
}
```